**Q: The Filevine plugin for Claude is read-only, isn't it?**

No. The tools listed for the Filevine API Connector include three whose names begin with `delete_`:

```
delete_Collections_TaskflowButtons
delete_Projects_Forms_TaskflowButtons
delete_fv_app_tasks
```

Two of them concern Taskflow buttons and one concerns tasks. The list also has two retrieval tools for Taskflow buttons:

```
get_Projects_Collections_TaskflowButtons
get_Projects_Forms_TaskflowButtons
```

The names do not pair up exactly: the collections delete tool is `delete_Collections_TaskflowButtons` with no `Projects_` part, while its retrieval counterpart is `get_Projects_Collections_TaskflowButtons`. The connector respects the permissions and access available to the connected Filevine user when Claude performs supported operations.